Slack's own IDs are the recommended keys for records that an integration keeps about channels in the Claude Tag API, a beta for Claude Enterprise organizations. The API's `slch_` channel IDs and `slws_` workspace IDs can change after a removal or a replacement, and the old value then returns `404`. With the Slack IDs saved, the integration can look the channel up again: List Slack Channels accepts `slack_workspace_id` (required) and `slack_channel_id` as filters and returns one item when the channel is set up under those IDs.